**New here. My Claude Academy export has strings starting with acen_, acco_ and user_. Which is which?**

The prefix tells you what the ID refers to in a List Academy Enrollments response (`GET /v1/organizations/academy/enrollments`). An ID beginning with `acen_`, such as `acen_01HXYZABCDEFGH`, identifies the enrollment itself, meaning one member's progress in one course, and sits in the `id` field. A value beginning with `acco_`, such as `acco_tk9do23ky8ac`, is a course ID and sits in `course_id`. Anything beginning with `user_`, such as `user_01WxYzAbCdEfGhJkMnPqRsTu`, is the member's user ID, found at `actor.user_id`.

This endpoint serves Claude Enterprise organizations through an Admin API key with the `read:academy` scope. It's unavailable to Claude Platform (Claude Console) organizations and to organizations with HIPAA readiness enabled.